**Manifest validation in Claude Code plugins**

Manifest validation is the set of checks Claude Code runs on a plugin's `plugin.json` when the plugin loads. It has three levels:

- **Syntax**: valid JSON format, no syntax errors, correct field types.
- **Fields**: `name` is present and validly formatted, `version` follows semantic versioning if present, paths are relative with a `./` prefix, and URLs are valid if present.
- **Components**: referenced paths exist, hook and MCP configurations are valid, and there are no circular dependencies.